`additionalProperties` has one permitted value on an object in a Claude structured outputs schema: `false`. The Claude API answers any other setting with a 400 error. The rule is shared by JSON outputs and strict tool use (`strict: true` on tools), and its effect is that Claude can return only the keys the schema lists. Some schema rules differ on Claude 5.5 and earlier models.

```json
{
  "type": "object",
  "properties": { "title": { "type": "string" } },
  "required": ["title"],
  "additionalProperties": false
}
```